**Making the Claude Code survey rarer, or stopping it**

How often the session quality survey shows up in Claude Code is a matter of probability, applied to sessions that are eligible for the survey. A team can pick a figure from `0` to `1`, such as `0.05`, or choose `0` to keep it from being shown. The figure goes in `feedbackSurveyRate`, in any settings file, as in `{"feedbackSurveyRate": 0.05}`. It also governs the survey inside the VS Code extension.